**I set a fetch size cap on my top-level agent, but one subagent has a different number. Does the smaller one apply?**

The two numbers aren't compared or merged. In a Claude Managed Agents (beta) multiagent session, `max_content_tokens`, which caps how much fetched page content `web_fetch` puts in the context, is resolved by precedence. A thread looks in this order:

1. its own tool configuration, if the value is set there
2. the agent that called it
3. the current configuration of the session's agent

Your subagent set its own value, so its thread uses that value, whether it is larger or smaller. `user_location`, which localizes `web_search` results, follows the same order. Domain lists work differently: `allowed_domains` lists intersect and `blocked_domains` lists add together.